Delete Service Account Workspace Member takes two path parameters, both strings. `workspace_id` is the ID of the workspace, and `service_account_id` is the ID of the service account to remove from it. In this beta organization endpoint of the Claude API, the workspace ID comes first in the path and the service account ID comes last:

```
DELETE /v1/organizations/workspaces/{workspace_id}/service_accounts/{service_account_id}
```

Requests must carry an OAuth access token with the `org:admin` scope.